Aisha, a graduate student, is writing a Linux viewer for her lab's Zoom video sessions. One part of her code delivers new pictures and another part draws them, and she needs a safe place to keep the newest picture between the two.

The Zoom plugin's SDK wrappers guide (`anthropics/knowledge-work-plugins`) uses a class called `QtVideoWidget`. It subclasses `QWidget`, declares `Q_OBJECT`, and keeps the latest frame in a `QImage` guarded by a `QMutex`, a lock that controls access to shared data:

```cpp
private:
    QImage m_currentFrame;
    QMutex m_mutex;
```

New frames arrive through one public method:

```cpp
void QtVideoWidget::updateFrame(const QImage& frame) {
    QMutexLocker lock(&m_mutex);
    m_currentFrame = frame;
    update();  // Trigger repaint
}
```

`updateFrame` takes a `QMutexLocker` on the mutex, stores the frame, and calls `update()` to trigger a repaint. The widget's `paintEvent` locks the same mutex before it reads `m_currentFrame`.